An engineer porting a kiosk application for a museum's virtual tours needs to know which files to include and how to get the object that controls her custom meeting interface on Windows.

In the Zoom Meeting SDK for Windows, that object is the Custom UI manager, `ICustomizedUIMgr`. It comes from a global SDK function, `CreateCustomizedUIMgr`, and calling `SetEvent` on it registers a listener for destroy notifications. The four Custom UI headers live in the `customized_ui/` folder. The Custom UI Video Rendering example in the Zoom plugin, from Anthropic's knowledge-work-plugins repository, shows it this way:

```cpp
#include <customized_ui/zoom_customized_ui.h>
#include <customized_ui/customized_ui_mgr.h>
#include <customized_ui/customized_video_container.h>
#include <customized_ui/customized_share_render.h>

ICustomizedUIMgr* pCustomUIMgr = nullptr;

SDKError err = CreateCustomizedUIMgr(&pCustomUIMgr);

// Register for destroy notifications
pCustomUIMgr->SetEvent(&myUIMgrEventListener);
```

The example runs this code when `onMeetingStatusChanged` reports `MEETING_STATUS_CONNECTING`.